# How to parse an Inference hooks file frame

This guide is for an AI security server, the HTTPS service that answers Inference hooks requests (Claude Enterprise only) with allow or deny. A file frame is the request sent when a member uploads a file covered by a file check, before storage and before Claude sees it. File checks are in beta and need **Check files** on.

1. Branch on `type` equal to `"file"` before touching other fields. The frame has no `messages` and no `model`; its payload is `file`.
2. Leave `session_id` out of the decision. The app supplied it, it is `null` without a session, and it doesn't establish that the conversation is real or belongs to the uploader.
3. Read the `file` object:

```json
{
  "file_name": "q2-report.docx",
  "media_type": "application/vnd.openxmlformats-officedocument.wordprocessingml.document",
  "size_bytes": 48213,
  "sensitivity_labels": {
    "type": "found",
    "labels": [
      {
        "type": "mip",
        "label_id": "33333333-3333-3333-3333-333333333333",
        "entra_tenant_id": "44444444-4444-4444-4444-444444444444"
      }
    ]
  },
  "content": {"type": "not_sent", "reason": "not_enabled"}
}
```

4. Allow for a shortened `file_name`. It comes from the caller or the upload route, and long names can be cut, usually keeping the extension, so the characters right before the extension are unreliable.
5. Treat `media_type` as best effort. Anthropic reads it from the bytes where possible, falls back to the caller's claim, and otherwise sends `application/octet-stream`.
6. Handle a `null` in `size_bytes`, which means the size wasn't known at send time. An integer may be caller-reported.
7. Count on `sensitivity_labels` and `content` being present. The first reports the outcome of Anthropic's search for labels; above, it found a `mip` (Microsoft Purview Information Protection) label. The second holds the file or the reason for its absence, and the value above is what arrives with **Send file content** off.
8. Return one verdict, which decides this upload.